Intake in the `fto-triage` skill (ip-legal plugin, Anthropic's claude-for-legal repository) consists of five questions asked in a single batch, after which Claude waits for the answer. The first asks for the product, process or feature, described by "the technical essence, not the marketing pitch." The second asks for technical detail such as architectural diagrams or specs. The third covers jurisdictions. The fourth asks about known patents: a competitor's portfolio, a known SEP (standards-essential patent) pool, an NPE letter, or something an engineer mentioned. The fifth asks how close the product is to launch.